An internal command-line tool at a textile wholesaler lets teammates type a number and check whether the Access Transparency log grew cleanly from that size. Some inputs come back as errors, and one comes back with nothing in it. The author wants to explain each result in the help text.

The tool calls the transparency log (beta) endpoint `GET /v1/compliance/transparency_log/consistency` in the Compliance API. Its required integer `from` is the tree size of a checkpoint (signed log statement) you already hold. An optional string `organization_id` is also accepted.

If the latest checkpoint has tree size 1207:

| `from` | Result |
| --- | --- |
| 0 | `400` |
| 1 through 1206 | consistency proof |
| 1207 | the empty proof |
| 1208 or more | `400` |

The valid range runs from 1 to the latest tree size, both ends included. The empty proof is the normal answer when the held size equals the latest size.